**The tool runner samples I've come across use `claude-opus-5-6`. Does that mean 4.x models are left out?**

They aren't. The tool runner, the beta feature in Anthropic's SDKs that executes tools when Claude calls them, supports six Claude 4-generation models:

- `claude-opus-4-8`
- `claude-opus-4-7`
- `claude-opus-4-6`
- `claude-opus-4-5-20251101`
- `claude-sonnet-4-6`
- `claude-haiku-4-5-20251001`

That is four Opus models, one Sonnet model and one Haiku model. Two of the IDs carry a date suffix, `claude-opus-4-5-20251101` and `claude-haiku-4-5-20251001`, so copy those in full. The ID goes in the `model` parameter of the runner call, which is `client.beta.messages.tool_runner(...)` in Python and `client.beta.messages.toolRunner(...)` in TypeScript.